Claude Code 2.1.349 added a sign-in prompt tied to tool calls. The prompt appears when the service behind a tool asks for authentication while the call is in progress. Two kinds of service trigger it: an MCP server and a claude.ai connector. Anthropic listed the prompt among the additions for that release of its agentic coding tool.